To learn which failure modes lead to confidently wrong reports, Claude reads `reference/gotchas.md`. To find the connector for a metric, and its fallback, it uses `reference/data_sources.md`. The format for a report spec, with worked examples, is in `reference/report_spec.md`, while the structure of the chat summary and workbook is in `reference/output_template.md`. Definitions of reports accumulate in `reference/saved_reports.md`. These five files support report-builder, a skill in Anthropic's Small Business plugin.